**Grepping our repos for old Claude clients before a migration to the Anthropic managed offering on Google Cloud. No Python here. What strings do I search for, and what goes in their place?**

Search for the clients of Claude Models on Google Cloud (Google managed) in the middle column. Replace each with the client for Claude Models on Google Cloud (Anthropic managed) on the right.

| Language | Google managed | Anthropic managed |
|---|---|---|
| C# | `AnthropicVertexClient` | `AnthropicGoogleCloudClient` |
| Go | `vertex.WithGoogleAuth()` | `googlecloud.NewClient()` |
| Java | `VertexBackend` | `GoogleCloudBackend` |
| PHP | `Anthropic\Vertex\Client` | `Anthropic\GoogleCloud\Client` |
| Ruby | `Anthropic::VertexClient` | `Anthropic::GoogleCloudClient` |
| Rust | `vertex::ClientBuilder` | `google_cloud::Client` |

Each match needs two edits: the code that imports the client and the code that creates it. Install the SDK package that provides the new client before making them.